**Ways to pass an image to the Claude API**

*What forms of image input does the Claude API take? Raw bytes only?*

There are three. Every image goes into the message as a content block of type `image`, and the `type` field inside its `source` object says where the picture comes from:

- `base64`: the encoded image is embedded in the request body itself.
- `url`: the block points to an image hosted online.
- `file`: the block carries a `file_id`, the identifier that the Files API returns after an upload. You upload once and can reference it many times.

All three work on the Claude API. Amazon Bedrock and Claude Models on Google Cloud (Google managed) accept `base64` alone.